Only a few output tokens are requested, and no tool executes, when Claude Code replays your sessions to count lost `thinking` blocks. Tools stay idle because `tool_choice` is `none` on every replay. The requests still reach the Claude Messages API and are billed normally, with the cost stated and your approval requested beforehand. Replaying with `"drop_block"` reveals the affected conversations, the turn, and the reason. This is the Measure step of `/claude-api preserved-thinking-migration` in the `claude-api` skill.